Session counts and cost figures from Claude Code are arriving in Dmitri's observability backend, yet he finds no record of individual prompts being submitted. As the site reliability engineer who set it up, he configured only `OTEL_METRICS_EXPORTER`.

Claude Code sends metrics and events by separate routes. Events, such as `claude_code.user_prompt`, go out through OpenTelemetry logs/events, and they are exported when the `OTEL_LOGS_EXPORTER` environment variable is configured. Its options are `otlp`, `console` and `none`.

```bash
export CLAUDE_CODE_ENABLE_TELEMETRY=1
export OTEL_LOGS_EXPORTER=otlp
export OTEL_EXPORTER_OTLP_PROTOCOL=grpc
export OTEL_EXPORTER_OTLP_ENDPOINT=http://localhost:4317
claude
```

To confirm the change, Dmitri submits a prompt and looks for the `claude_code.user_prompt` event. If nothing arrives, he starts `claude --debug-file <path>` and reads that log for `[3P telemetry]` errors, which report failures from the exporters he configured.